# Exam question: repair this retry logic (Anthropic Python SDK)

**Question.** The runner below comes from `client.beta.messages.tool_runner(..., stream=True)`, built by the application's own `make_runner` helper. Its tools use eager input streaming, so their arguments arrive while Claude writes them. Name every defect in the recovery code.

```python
runner = make_runner(history)
for attempt in range(3):
    for stream in runner:
        for event in stream:
            show(event)
        try:
            message = stream.get_final_message()
        except ValueError:
            break
        history.append({"role": "assistant", "content": message.content})
```

**Model answer.**

1. *The guard is misplaced.* When tool-input JSON is unparseable, `ValueError` comes out of stream iteration, which happens above this `try`. The handler belongs around the entire `for stream in runner` loop.
2. *The runner is reused.* Once consumed, a runner cannot be iterated again. Each attempt has to call `make_runner(history)` anew.
3. *The history is half recorded.* Only assistant turns are saved. When a turn continued through tool use, its tool-result half must be present too, or the Claude API rejects the restart. After confirming that `stop_reason` is `tool_use` or `pause_turn`, append `runner.generate_tool_call_response()` if it is not `None`. On any other stop reason, stop without calling it.

**Follow-up A: could the handler read the conversation from the failed runner?** No. The Python runner has no `params` read, which is why the application mirrors the history during iteration.

**Follow-up B: did the tool function run on the unparseable input?** It did not. The runner refuses to call your function in that case, and the `ValueError` raised from the per-turn stream is how the failure shows itself.